On her first day with a new team, mobile engineer Chloe is told to "grab the add-on we all use" for Claude Code. It comes from an outside author's GitHub repository, and she isn't sure whether one command fetches it or whether something must happen beforehand.

Using a plugin from a third-party marketplace, meaning an author's own plugin catalog, takes two steps in a Claude Code session, in this order:

```
/plugin marketplace add <owner>/<repo>
/plugin install <plugin>@<marketplace-name>
```

The first command adds the author's repository as a marketplace. The second installs one plugin from it, with the marketplace's name after `@`; Claude Code prints that name when the add finishes. Because Anthropic doesn't review third-party marketplaces, Chloe should read Claude Code's "Plugin security and trust" guidance before running the first command.